Updating E911 digital signage through the Zoom Rooms API takes a `PATCH` request to `/rooms/events`, while getting a list of digital signage contents takes a `GET` request to `/rooms/digital_signage`. The partner-built Zoom plugin in anthropics/knowledge-work-plugins, whose Rooms reference mirrors the Zoom API Hub OpenAPI document, gives these calls the operation IDs `manageE911signage` and `listDigitalSignageContent`. The first differs from `PATCH /rooms/{id}/events`, which is the Zoom Room controls operation `ZoomRoomsControls`.

```
PATCH https://api.zoom.us/v2/rooms/events
GET   https://api.zoom.us/v2/rooms/digital_signage
```